**Q: What are the safe ways for a tool set to change during a Claude Opus 5.6 conversation? Some tools are ours, and some come through the MCP connector.**

Two beta features cover this. They matter because Claude Opus 5.6's prefix check requires the `tools`, the `system` prompt, and the messages before a returned thinking block to be unchanged, and a failure returns a 400 error by default.

To add or remove tools yourself, do it in a system message and send the beta header for your platform. This is append-only and keeps your prompt cache hits.

For the MCP connector, pin the MCP tool lists. Without a pinned list, a change to a server's tools can fail the check.